# The session object on Amazon Bedrock

A successful call to Create Session (`POST /anthropic/v1/sessions`), the beta Claude Managed Agents endpoint on Amazon Bedrock, returns a `BetaManagedAgentsBedrockSession` object. Its `type` is `"session"`, and its `id` begins with `sesn_` and has at most 64 characters. Among its fields are `agent`, `archived_at`, `budget`, `created_at`, `created_by`, `environment_id`, `metadata`, `outcome_evaluations`, `resource_arn` and `resources`. The value of `archived_at` is null until the session is archived, and `created_by` is null when no creator was recorded.

**The agent.** The `agent` field is the session's own copy of its agent rather than a bare reference. It carries `id`, `name`, `description`, `model`, `system`, `mcp_servers`, `skills`, `tools` and `multiagent`. Its `version` records the agent version from which the session was created.

**Two ARNs.** The object holds two ARNs that identify different things. The `environment_id` field is the ARN of the sandbox in which the session's built-in tools run. The `resource_arn` field is the ARN of the session itself and does not refer to an IAM role. It never changes, and it is null for a session that was created without one.

**The spend ceiling.** The `budget` field holds the limit on spending that is enforced for the session. When no budget is set, the value is null. The field may also be missing from the response, and a client should interpret that absence as no budget.

**Outcomes.** The `outcome_evaluations` array reports evaluation state per outcome. Amazon Bedrock does not support outcomes, so the array is empty unless the session already holds one.